**PlaceCall: questions and answers**

*What is PlaceCall?*
It is a plugin in the Claude marketplace that places phone calls to US businesses through an AI caller.

*Which tools does the plugin provide?*
There are five: `answer_question`, `get_call_result`, `place_call`, `prepare_call` and `suggest_places`.

*What if I know what I need but not whom to call?*
PlaceCall can propose businesses that fit your request. For every business it suggests, it supplies a phone number along with a brief that is ready to use for the call.

*Will the business know it is talking to an AI?*
Yes. Every PlaceCall call begins with two disclosures: that the caller is an AI assistant, and that the line is recorded. The person who answers hears both at the start of the call.

*What happens if the business asks something I never mentioned?*
Suppose you asked PlaceCall to book an appointment and the receptionist wants to know whether morning or afternoon works better. If your request didn't cover that point, PlaceCall brings the question to you in the chat. Once you reply, it relays your answer to the call, so the business gets your response and not something drawn from the original request alone.